For work on collections, their schemas and their items, Claude can draw on eight tools from a single Marketplace plugin. Items are handled by `collectionItems_get`, `collectionItems_add`, `collectionItems_update` and `collectionItems_delete`; schemas by `collectionSchema_create`, `collectionSchema_get` and `collectionSchema_update`; and `collections_list` is named for listing the collections themselves. These eight make up a third of the 24 tools listed for the Craft plugin on the Claude Marketplace.